The founder of a quiz-generation app asks her engineer two things about their Claude API workload: how fast it can get without spending more, and whether paying extra is worthwhile. His draft report names a single winner, which answers neither clearly.

A measured latency search reports two results side by side. Both come from the eligible configurations: model, effort and thinking settings, with their other changes, that clear the quality bar, hold any limit on the second wait and sit within the cost limit per task.

He takes the fastest on the chosen wait twice. The first pick is among those costing no more per task than the baseline, the current setup, and shows what the changes give with no money added. The second is among all eligible ones. The gap between them is what the extra dollars buy. He recommends one, says what would change the choice, and she decides.